Taking a resource off a Managed Agents session requires two IDs, and the Anthropic Java SDK puts them in different places. The resource ID leads as a positional argument, while the session ID sits inside the params object. That order differs from the `add` method for session resources, where the session ID comes first. Build `ResourceDeleteParams` (package `com.anthropic.models.beta.sessions.resources`) and call `client.beta().sessions().resources().delete`.

```java
var params = ResourceDeleteParams.builder()
    .sessionId(session.id())
    .build();

client.beta().sessions().resources().delete(resource.id(), params);
```